**Authenticating a plugin marketplace fetch in Claude Desktop on 3P**

Unless configured otherwise, Claude Desktop on 3P (third-party deployments) fetches a plugin marketplace with no credential. A marketplace that needs one can use the user's own Git credential (`userGit`) or the output of a helper script (`credentialHelper`). A hosted `marketplace.json` with a `url` source has a further option, the gateway or bootstrap credential (`inferenceCredential`), provided the manifest shares that gateway's or bootstrap server's origin. `github` and `git` sources can't use it. These choices, plus `anonymous`, are the values of `credentialKind` in an `allowedPluginMarketplaces` entry.

```json
{
  "source": "github",
  "repo": "example-org/private-plugins",
  "credentialKind": "userGit"
}
```